**Platform-specific limitations on Agent Skill packages**

Agent Skills, folders of instructions and scripts that Claude uses for a task, run in a code execution environment whose limits vary by platform.

| Platform | What the environment allows |
|---|---|
| claude.ai | Installing from npm and PyPI, pulling from GitHub repositories |
| Claude API | No network access, no runtime package installation |

Authors should write the required packages into `SKILL.md`, the Skill's main instruction file, and confirm each one against the code execution tool documentation.